"Address details" is the enrichment tab in the workbook built by tres-export-3rd-party-contacts, a skill in the TRES Finance plugin for Claude Code. It has seven columns: Contact Address, Network, Inflow Txs, Outflow Txs, Inflow USD, Outflow USD and Total USD. Rows are sorted by Total USD in descending order. An example row from the skill:

| Contact Address | Network | Inflow Txs | Outflow Txs | Inflow USD | Outflow USD | Total USD |
|---|---|---|---|---|---|---|
| 0xABC... | EVM | 142 | 38 | 1,240,500 | 890,200 | 2,130,700 |